**Who holds MCP tool credentials and picks tool names on Bedrock**

Credentials for an agent's MCP tools are kept by the service that provides those tools when you use the Claude Managed Agents beta on Amazon Bedrock, and that same service decides what each tool is called. It is the Amazon Bedrock AgentCore Gateway. An agent definition carried over from the Claude API that points at an MCP server's URL has to change, since Bedrock expects the ARN of a gateway in its place.